Each Claude API request that carries a Developer API key is made on behalf of someone, or of no one, depending on the key. When the request acts as a human owner and is bound by that owner's roles, the key is a personal key. When it acts as a service account, the key is a service account key. A request with no identity behind it is using a workspace key, the legacy type that new integrations should avoid in favor of the other two.